# Worked Example: Translating HTTP Requests into Anthropic Go SDK Calls

A developer is porting a script that makes these six requests and wants the matching beta methods in the Anthropic Go SDK.

```
POST /v1/files
GET  /v1/files
POST /v1/skills
GET  /v1/skills/{skill_id}
POST /v1/skills/{skill_id}/versions
GET  /v1/skills/{skill_id}/versions
```

The first pair belongs to `client.Beta.Files`. The POST maps to `Upload`, which takes `anthropic.BetaFileUploadParams` and returns `*anthropic.BetaFileMetadata`. The GET maps to `List`, which takes `anthropic.BetaFileListParams` and returns `*pagination.PageCursor[anthropic.BetaFileMetadata]`.

Requests three and four belong to `client.Beta.Skills`, where the creating method is named `New`. It accepts `anthropic.BetaSkillNewParams`. `Get` accepts a skill ID string and `anthropic.BetaSkillGetParams`. The result of each is `*anthropic.BetaSkill`.

The last two requests share a path and differ by verb, and both map to `client.Beta.Skills.Versions` with the skill ID as the positional argument. POST is `New` with `anthropic.BetaSkillVersionNewParams`, which adds a version and returns `*anthropic.BetaSkillVersion`. GET is `List` with `anthropic.BetaSkillVersionListParams`, which returns `*pagination.PageCursor[anthropic.BetaSkillVersion]`.

With `client` as the SDK client, `ctx` as a `context.Context` and each params variable holding the type named above, the port reads as follows (error checks omitted):

```go
file, err := client.Beta.Files.Upload(ctx, uploadParams)
files, err := client.Beta.Files.List(ctx, fileListParams)
created, err := client.Beta.Skills.New(ctx, skillNewParams)
fetched, err := client.Beta.Skills.Get(ctx, skillID, skillGetParams)
added, err := client.Beta.Skills.Versions.New(ctx, skillID, versionNewParams)
versions, err := client.Beta.Skills.Versions.List(ctx, skillID, versionListParams)
```